**An engineer who works in a single region asked for rights to edit telemetry destinations. Surely that only touches their region's data?**

That assumption is wrong. On Claude Platform on AWS, each workspace is bound to a region, but a telemetry destination isn't confined the same way: it can export telemetry from every workspace in the organization, in every region.

Two IAM actions deserve care for this reason. `CreateAccountTelemetryDestination` authorizes `POST /v1/organizations/telemetry_destinations`, and `UpdateAccountTelemetryDestination` authorizes `POST /v1/organizations/telemetry_destinations/{id}`. Both are account-scoped and take `Resource: "*"`, so putting a workspace ARN on the statement has no effect. Give either action to your engineer only if you trust that person with all of the organization's telemetry, across all workspaces and regions.